**Q: Default font for the comps-analysis skill?**

Times New Roman. The comps-analysis skill in Anthropic's anthropics/financial-services repository suggests it for comparable company analysis spreadsheets and describes it as "professional, readable, industry standard". The suggested sizes are 11pt for data cells and 12pt for headers. Bold text is used for three things: section headers, company names and statistic labels such as Maximum or Median.

All of this typography is a suggested default. If the user states a formatting preference or uploads a template file, the skill tells Claude to follow that instead of Times New Roman at 11pt and 12pt.